When a sensor at a sailing marina reports high winds, a short-lived handler creates an assistant run and then sends it instructions in a second request. If the handler dies between the two, the run sits doing nothing.

Claude Managed Agents collapses both into one call with `initial_events`, an optional array sent at session creation and processed in order. In Python:

```python
session = client.beta.sessions.create(
    agent=AGENT_ID,
    environment_id=ENVIRONMENT_ID,
    initial_events=[
        {"type": "user.message", "content": [{"type": "text", "text": "Draft a wind advisory for berth holders."}]},
    ],
)
```

A non-empty list creates the session directly in `running`, never passing through `idle`, so the handler checks `status` on the response. Only `user.message` and `user.define_outcome` are accepted, up to 50 events. If any event fails validation, no session is created. The create response does not echo the events; `sessions.events.list(session.id)` reads them back.